Two engineers at a manufacturer disagree over a bug report. Their Claude Agent SDK app runs on Microsoft Foundry with Claude Code v2.1.266, and resumed sessions pick up prompt edits at once. Elin tried setting the recording option both ways and saw no difference.

The version explains it. System prompt recording means that Claude Code keeps the prompt from a session's first request and reuses it until compaction, and the `snapshot` field on the system prompt's object form controls it. Before Claude Code v2.1.268, sessions that don't fetch feature flags rebuilt the system prompt on every request, and `snapshot` had no effect. That group included sessions on Amazon Bedrock, Google Cloud's Agent Platform, and Microsoft Foundry.

For `snapshot` to matter in her Foundry sessions, Elin needs the app to run Claude Code v2.1.268 or later.